# Reference: What the agents-md Mod Calls on `$`

Hooks in a Claude Code mod are functions of the form `($, e, next)`. The built-in agents-md mod, which loads `AGENTS.md` as project instructions, makes seven calls on `$`: `fs.ancestors`, `session.root`, `session.cwd`, `env.get`, `ui.log`, `telemetry.log` and `telemetry.mark`.

**Finding files.** `fs.ancestors` performs the directory walks and returns each found file's `parts`, which keep the file and its imports apart. On a thin client, where the workspace files are remote, it comes back with nothing, as the engine's own walk does.

**Reading the environment.** `env.get` fetches `HOME` and `USERPROFILE` once per load, so that a `~/` path the model hands to a Read resolves to the place the Read tool reads. The profile comes first on a Windows spelling of the working directory.

**Reporting usage.** `telemetry.log` and `telemetry.mark` depend on another mod, since `$.telemetry` is the telemetry plugin's noun. Without that plugin seated, the calls find no noun and are dropped without a trace, and nothing else changes. Every row passes through `$.telemetry.log` and contains only counts and closed choices, never a path or the text of a file.

The `agents_md_load` row shows both telemetry calls together. At the first context of a load under `claude-md-or-agents-md` or `claude-md-and-agents-md`, it reports `mode`, `file_count`, `import_count`, `total_content_length`, `yielded` and `walk_failed`. Here `file_count` is the number of `AGENTS.md` files handed to the engine, and `import_count` is the number of their `@` imports. The `yielded` property records that `claude-md-or-agents-md` stood down because the project had its own `CLAUDE.md`. Alongside the row goes a single `$.telemetry.mark` for feature `agents_md`, which reads `ok`, or `sad` with reason `walk_failed`.